**Does streaming Claude's thinking summaries qualify for ZDR?**

*Short one: is streamed summarized thinking on Claude Platform ZDR eligible, and is there a catch?*

It is eligible, with one condition. ZDR stands for zero data retention. Streaming thinking summaries is the feature in which a Messages API request sets `display` to `"summarized"` in its `thinking` field and streams a summary of Claude's reasoning before the answer, and it is eligible for ZDR. The condition is that restrictions apply to Covered Models, so the eligibility is not unconditional across all models. Check whether the model you plan to call is a Covered Model and what its restrictions are.